A recipe-planning chat turns thinking on for weekly meal plans and off for small talk, inside one conversation. Every switch costs it the cached history. The developer also hesitates to write an effort value into requests, fearing that would break caching too.

On the Claude API, toggling thinking between requests invalidates the messages cache on all models. Changing `output_config.effort` behaves the same as changing thinking parameters. On models that render the thinking configuration ahead of tools and system, those caches are lost as well.

Pin thinking and effort per route instead of varying them per request. The hesitation is unnecessary in one case: explicitly setting a model's default effort is equivalent to omitting it. A request that names the default and one that leaves it out are treated alike, so pinning the default costs no cache hits.